**Lab exercise: print your first environment ID (Claude Managed Agents, Go)**

*Goal.* Write a Go program that creates a Managed Agents cloud environment with limited networking and prints its identifier. The Managed Agents calls live under `client.Beta`.

*Step 1: add the SDK.*

```bash
go get github.com/anthropics/anthropic-sdk-go/v2
```

*Step 2: supply credentials.* A client built with `anthropic.NewClient()` and no options resolves credentials from the environment. Any of three sources works: `ANTHROPIC_API_KEY`, `ANTHROPIC_AUTH_TOKEN`, or a profile from `ant auth login`.

*Step 3: write the program.* Import `context` and the SDK. The package `github.com/anthropics/anthropic-sdk-go/v2/option` is needed only when you set client options, and this program sets none.

```go
package main

import (
    "context"
    "fmt"

    "github.com/anthropics/anthropic-sdk-go/v2"
)

func main() {
    client := anthropic.NewClient()
    ctx := context.Background()

    environment, err := client.Beta.Environments.New(ctx, anthropic.BetaEnvironmentNewParams{
        Name: "my-dev-env",
        Config: anthropic.BetaEnvironmentNewParamsConfigUnion{
            OfCloud: &anthropic.BetaCloudConfigParams{
                Networking: anthropic.BetaCloudConfigParamsNetworkingUnion{
                    OfLimited: &anthropic.BetaLimitedNetworkParams{
                        AllowPackageManagers: anthropic.Bool(true),
                        AllowMCPServers:      anthropic.Bool(true),
                    },
                },
            },
        },
    })
    if err != nil {
        panic(err)
    }
    fmt.Println(environment.ID)
}
```

*Step 4: check your work.*
- The printed value starts with `env_`.
- The context is the first argument to `client.Beta.Environments.New`, ahead of the parameters struct.
- The program tests `err` before it touches `environment.ID`.
- `OfCloud` selects the cloud configuration, and `OfLimited` inside `Networking` selects limited networking.

*Keep in mind.* This lab creates the environment in code for practice. The recommended route is to define environments as version-controlled files and sync them with `ant apply` from the Anthropic CLI, reserving in-code creation for programmatic provisioning.